**I have the `developer` role and tried to delete a stale organization webhook endpoint with my personal key. What response should I expect, and will it tell me what to ask my admin for?**

Expect a `403`. The organization webhooks API (beta, on the Claude API) returns that status when your account's role doesn't include the permission a request needs, and the error names the missing permission, so you can quote it to your admin. With a personal key scoped to the organization, your organization role decides what you can do. Both `developer` and `admin` can list or get webhook endpoints. Creating, updating, or deleting an endpoint, or replacing its signing secret, takes `admin`. That puts `DELETE /v1/organizations/webhooks/{webhook_endpoint_id}` out of reach for the `developer` role.